While wiring up a lab-inventory agent whose tools run on a university server, a developer has one piece of code fetching jobs and another carrying them out. He cannot tell which of the two should declare a job finished.

In a Claude Managed Agents self-hosted sandbox, the poller claims work items from Anthropic's queue, and its `auto_stop` option posts a stop signal after the iterator exits. When the claimed items go to `handle_item()`, set `auto_stop=False`, because `handle_item` force-stops the work item itself. With the Python SDK:

```python
async for work in client.beta.environments.work.poller(
    environment_id=environment_id,
    environment_key=environment_key,
    block_ms=None,
    drain=True,
    auto_stop=False,
):
    await client.beta.environments.work.worker(workdir="/workspace").handle_item(
        work_id=work.id,
        environment_id=environment_id,
        session_id=work.data.id,
        environment_key=environment_key,
        work_secret=work.secret,
    )
```

TypeScript spells the option `autoStop: false`, and Go spells it `AutoStop: param.NewOpt(false)`.